Narrowing an admin key to one task through scopes isn't an option in a Claude Console organization. The same key opens the Rate Limits API, the Claude Code Analytics API, the Usage and Cost Analytics API, its legacy counterpart the Usage and Cost API, and the Admin API, although sensitive actions like inviting members are token-only by default. Two APIs depend on creation time: the Activity Feed needs the Compliance API enabled beforehand, and the Safety Cases API must have been available. This scopeless credential is the Console Admin API key, tied to the organization that created it.